Someone browsing the Claude marketplace for a plugin that finds and verifies email addresses will come across an entry built around Tomba's API. That API is presented as an email finder and verification API, and the plugin is described as an MCP server for it. The entry is named Tomba MCP Server, and its tagline reads "MCP server for Tomba email finder and verification API."